Getting a user into a custom Zoom video session with camera and microphone running starts with a client from `const client = ZoomVideo.createClient()`, a singleton that returns the same instance. Next come `await client.init('en-US', 'Global', { patchJsMedia: true })` and `await client.join(topic, signature, userName, password)`. Once joined, the app calls `const stream = client.getMediaStream()`, followed by `await stream.startVideo()` and `await stream.startAudio()`, and finishes by attaching the video to the DOM. That order is the quick-start sequence of the Zoom Video SDK for Web, as given in the Zoom plugin's `video-sdk/web` skill for Claude.